**Our tracing receiver is live at an HTTPS address made of a raw IP and port 8443. Good enough for the Claude API to send OpenTelemetry traces to?**

Not as it stands: both the IP address and the port have to change. The Claude API delivers traces to an OTLP/HTTP endpoint (OTLP is the OpenTelemetry Protocol) that accepts protobuf encoding at an HTTPS URL on port 443. The URL must use a hostname, so give the receiver a name such as `gateway.example.com` and serve it on 443. Confirm that it accepts protobuf payloads too. Your organization also needs credentials for the endpoint, such as an API key, so that the Claude API can authenticate when it sends spans.